# Timeline of One policy-monitor Sweep

A sweep is the mode in which the policy-monitor skill, in the ai-governance-legal plugin of Anthropic's claude-for-legal repository, checks saved outputs against a company's AI policy. It proceeds in stages.

**Stage 1: Load the policy.** The skill has Claude read the plugin's CLAUDE.md config and also the actual AI or acceptable use policy document whose path appears under `## Outputs`. The config merely summarizes the commitments, so suggested edits are based on the full document, which is authoritative.

**Stage 2: Fix the scope.** The `Last policy sweep` date sets the boundary, and only output files dated after it are scanned. With no date on record, every file is scanned as a first sweep. With no new files, the report says the AI policy appears current with recent practice and names the next scheduled sweep date.

**Stage 3: Extract and diff.** Approved practices are pulled from each output and compared with current policy commitments and with the use case registry.

**Stage 4: Classify.** Where the policy misrepresents current practice, the gap is REQUIRED. Where the policy is silent, it is ADVISABLE.

**Stage 5: Draft and flag.** Each gap receives a quotation of the current policy, a description and suggested language. Use cases found in the outputs but absent from the registry are flagged.

**Stage 6: Present and wait.** The results go to the human, and the config stays untouched until an acknowledgment such as "sweep acknowledged" or "results reviewed" arrives.

**Stage 7: Stamp.** Two fields are then updated:

```
Last policy sweep: [date of acknowledgment]
gaps_found: [N]
```

N is the number of REQUIRED plus ADVISABLE gaps from that sweep. Stamping sooner would let an unreviewed sweep silently roll forward and suppress the next sweep's attention to the same gaps.